Someone who wants to teach Claude a specific workflow with a custom skill benefits from first seeing how skills behave. Anthropic's pre-built skills provide that view. With Code execution and file creation enabled, a request such as "Create a PowerPoint presentation about Q3 results" causes Claude to use the built-in PowerPoint skill automatically. Working with pre-built skills before writing custom ones is the best practice that Anthropic calls "Start simple."